A support lead at a bike-rental company wants to paste an exchange between a user and an agent into a ticket. He needs only the words that each side said, without the surrounding structure or quotation marks.

For a Claude Managed Agents session in which the agent has already replied, the `ant` CLI can print the conversation as plain text:

```bash
ant beta:sessions:events list \
  --session-id session_01JZCh78XvmxJjiXVy3oSi7K \
  --type user.message \
  --type agent.message \
  --transform 'content.0.text' \
  --raw-output \
  --format auto
```

The `--type` flag is repeated, and each use names one event type to list, here the user's messages and the agent's messages. `--transform 'content.0.text'` selects the text of the first block in each message. `--raw-output` drops the quotes around that text, and `--format auto` overrides the interactive explorer that list commands open by default in a terminal.